"Don't let infrastructure slow down your agent build" is an article by Alexander Bricken in Anthropic's Notes from the Field series, dated December 14, 2026. Among its recommendations for evaluating enterprise agents, it advises teams to sample the agent's production runs and to turn any new failures they find into test cases. The stated benefit is a supply of new samples for growing the test set used to evaluate the agent.